**When SDK spans belong in a token total**

If a Claude Messages API request has OpenTelemetry spans from the API, leave its Anthropic SDK span out of the token sum. If it has none, the SDK span supplies the numbers: total `gen_ai.usage.input_tokens` and `gen_ai.usage.output_tokens` there. Should the API have compacted that request's context, include `anthropic.usage.compaction.input_tokens` and `anthropic.usage.compaction.output_tokens` as well. The SDK span to select is the `CLIENT` kind of `anthropic.messages.create`; the API's server span shares the name, so filter on kind.